Dispatchers, drivers and managers at a courier company all use the same route-planning assistant. Its developer considers registering every employee separately with Anthropic so that their Claude requests can be told apart.

One Claude API user profile per end customer is the rule, so the courier company gets a single profile, and it stands for the company rather than whoever is typing. To identify the person as well, set the optional `metadata.user_id` on the Messages request. In the Python SDK:

```python
message = client.messages.create(
    model="claude-opus-5-6",
    max_tokens=1024,
    messages=[{"role": "user", "content": "Hello, Claude"}],
    user_profile_id=profile_id,
    metadata={"user_id": "dispatcher-17"},
)
```

`profile_id` is the company's `uprof_` ID. Note where `user_id` sits: in the request's own `metadata` object. The user profile has a `metadata` field too, and the person's identifier doesn't go there.